**Scalar, structured and repeatable flags in `ant`**

These three flag kinds cover how Anthropic's `ant` CLI turns command-line arguments into a Claude API request body.

- **Scalar:** a single value maps directly to its field, as in `--name "Research Agent"`.
- **Structured:** the value is strict JSON or relaxed YAML, meaning keys may be unquoted, as in `--model '{id: claude-opus-5-6}'`.
- **Repeatable:** each use appends one element to an array. `--tool`, `--event` and `--message` work this way.

The `--name` and `--model` examples come from `ant beta:agents create`, a beta command that also takes repeated `--tool` flags.